**Does `client.beta.files` still send the old Files beta header?**

*I always assumed that the beta Files namespace in Anthropic's SDKs adds `files-api-2025-04-14` automatically. Has that changed?*

It has, and the cutoff is your SDK release. From the versions below, the Files API beta namespace stops sending `files-api-2025-04-14`. It also returns the same shapes as the stable namespace (`client.files` in Python), under type names prefixed with `Beta`.

| SDK | Changed in |
| --- | --- |
| Python | 1.2.0 |
| TypeScript | 0.122.0 |
| C# | 12.44.0 |
| Go | 1.68.0 |
| Java | 2.59.0 |
| PHP | 0.45.0 |
| Ruby | 1.67.0 |
| Rust | 0.1.0 |

Rust 0.1.0 is that SDK's first release. Earlier releases of the other SDKs send the header from the beta namespace even if you pass no beta names.